**Q: Since the estate and tax brief pulls last year's tax numbers, I figured Claude would suggest moves like a conversion or some gifting. Is that part of it?**

That's not part of it. In Anthropic's Claude for Financial Advisors plugin, the estate-and-tax-brief skill puts tax advice and tax strategy out of scope. Its prior-year tax look-back, the part of the brief that reports last year's tax figures, is described as "reported context, not a plan." Claude is told never to recommend a conversion, a harvest, a gifting move or a filing position. It is also told never to recompute a figure that the connected system reports, and each figure in the look-back is attributed to the return or report it came from.